**Rejecting a prompt from a hook**

*How do I reject a prompt from a `UserPromptSubmit` hook? I figured Claude would read my explanation and pass it along.*

In Claude Code, return JSON with `decision` set to `"block"` and a `reason`:

```json
{
  "decision": "block",
  "reason": "Explanation for decision"
}
```

Omit `decision` to let the prompt proceed. The alternative is to exit with code 2, in which case the hook's stderr text is treated the same way as `reason`.

The explanation goes to the user, not to Claude: `reason` is shown to the user and isn't added to Claude's context. The exception is a hook that blocks Code Mode output before v2.1.328.